**Code Review: Replace the Hand-Written Loop in the TypeScript Support Agent**

This pull request adds a Claude Messages API agent in TypeScript with a custom `while` loop and an adapter for an MCP server. I am requesting changes.

**1. The loop duplicates the SDK.** Your code calls the API, looks for tool use requests, runs our functions, returns the results and repeats until Claude makes no further calls. The beta tool runner in the TypeScript SDK does exactly this sequence.

**2. The MCP adapter can go.** The TypeScript SDK already turns an MCP server's tools into runner tools, as do the Python, Java, Go, Ruby, PHP and C# SDKs. Please delete the bridge.

**3. Error handling does not justify the loop.** The description says that we must stop when the order lookup fails. On the runner, `generateToolResponse()` exposes the tool result before it goes to Claude, and from there we can halt or handle the failure ourselves. The Python counterpart is `generate_tool_call_response()`.

**4. Caching does not justify it either.** You add `cache_control` to the large catalog result for prompt caching. The runner allows a result to be mutated on its way back to Claude, so both this edit and your output reformatting carry over.

**5. One planned feature would change my answer.** The roadmap mentions async tools, meaning slow calls that are answered immediately with `status: "running"`. The tool runner does not support them. If that feature ships, a hand-written loop becomes necessary. Today's tools are not async, so the runner fits.